The Send Events endpoint for Claude Managed Agents on Amazon Bedrock is a beta API that takes a POST at `https://bedrock.$AWS_REGION.amazonaws.com/anthropic/v1/sessions/$SESSION_ID/events`. The documented curl example sets the headers `Content-Type: application/json`, `anthropic-version: 2026-10-21` and `anthropic-beta: managed-agents-2026-04-01`, alongside its AWS credentials:

```bash
curl https://bedrock.$AWS_REGION.amazonaws.com/anthropic/v1/sessions/$SESSION_ID/events \
    -H 'Content-Type: application/json' \
    -H 'anthropic-version: 2026-10-21' \
    -H 'anthropic-beta: managed-agents-2026-04-01' \
    --aws-sigv4 "aws:amz:$AWS_REGION:bedrock" \
    --user "$AWS_ACCESS_KEY_ID:$AWS_SECRET_ACCESS_KEY" \
    -H "x-amz-security-token: $AWS_SESSION_TOKEN" \
    -d '{"events": [{"content": [{"text": "Summarize claim 2291.", "type": "text"}], "type": "user.message"}]}'
```